For a company that wants each Claude output to be on-brand and grounded in its business, one Claude Marketplace listing argues against depending on PDFs or isolated skill.md files. It claims that its plugin instead carries three things into Claude: the company's brand, its knowledge and its guardrails. The listing that makes this case belongs to the Jasper plugin on claude.com.